**Moving a newsroom tool to a newer dated API**

A developer maintains a headline-suggestion tool for a newsroom, written in TypeScript. She has been asked to put it on the `2026-10-21` edition of the Claude API and is searching her code for the place where that date is chosen.

Each request to the Claude API uses an API version. With the Anthropic TypeScript SDK (`@anthropic-ai/sdk`), the installed package determines it: requests use whichever API version was current when that SDK's major version was released. The way to adopt a new API version is therefore to upgrade to a new major version of the SDK.

Version 1.0.0 of the TypeScript SDK is the first to use API version `2026-10-21`. If the newsroom tool depends on an earlier release, she upgrades it to 1.0.0 to reach that API version. Updates within the same major version keep requests on the same API version.